**Q: Tool context bloat on Claude Platform: what are my options, and which is best?**

There are four, and none is best in general, because each addresses a separate source of pressure on the context window:

- **Tool search** cuts the tool definitions that get loaded upfront.
- **Programmatic tool calling** cuts `tool_result` roundtrips, the back-and-forth of returning each tool's output to Claude.
- **Prompt caching** cuts the token cost of sending the same tool definitions repeatedly.
- **Context editing** clears old `tool_result` blocks out of the history.

Find out where your tokens go first, then choose the match. If unused definitions dominate, tool search is the fit. If the history is full of stale tool outputs, context editing is the one to apply.